Renaming an RBAC Group to "Engineering" from the command line takes the group's ID, an API key and a short JSON body:

```bash
curl https://api.anthropic.com/v1/organizations/rbac_groups/$RBAC_GROUP_ID \
    -H 'Content-Type: application/json' \
    -H 'anthropic-version: 2026-10-21' \
    -H "Authorization: Bearer $ANTHROPIC_API_KEY" \
    -d '{"name": "Engineering"}'
```

The organization must be a Claude Enterprise one, and the group must not have come from an identity provider (source type `"scim"`), since the API cannot modify those. The Claude API endpoint this curl command reaches is the beta Update RBAC Group.